**Q: I'm new to running background agents in Claude Code. When one of them pops up a permission prompt and I realize I'd rather halt everything, is there a quick key for that?**

Yes. Press Ctrl+X Ctrl+K, the shortcut that stops all background agents in Claude Code. Note the scope: it stops all of them, not only the agent whose prompt you are looking at.

You don't need to memorize the keys on a recent version. Claude Code 2.1.290, released October 5, 2026, improved permission prompts from background agents so that they show the Ctrl+X Ctrl+K shortcut. Run `claude --version` to confirm that you have 2.1.290 or later if you don't see it in the prompt.